**Finding the edit that broke a thinking replay**

When a Claude Sonnet 5.5 request is rejected because earlier content changed beneath a thinking block, the Claude API's 400 response points to the first differing location. A path such as `messages.0.content.0` refers to the opening message's first content block. The response also suggests taking the block out, or setting `thinking.block_binding.prefix_mismatch_behavior` to `"drop_block"`, a control used with the beta header `thinking-binding-controls-2026-08-01`. Accounts created on or after August 31, 2026 see this rejection by default, and older ones see it after opting in to `"error"`. It is recognizable by the wording "Invalid `signature` in `thinking` block. The block is bound to a different conversation".